Cloud Run becomes Fargate and Cloud SQL becomes RDS: these are example pairings of Google Cloud Platform (GCP) services with their Amazon Web Services (AWS) equivalents. Matching every GCP service to an AWS counterpart in this way is the job of the Design phase, which sits between Clarify and Estimate in the Migration to AWS plugin (migration-to-aws) listed on claude.com.